**`.mcp.json` registration for a custom Claude Code channel**

A project-level `.mcp.json` file tells Claude Code how to launch a custom channel, an MCP server that pushes outside events into a session (channels are in research preview). The channel gets an ordinary entry under `mcpServers`:

```json
{
  "mcpServers": {
    "webhook": { "command": "bun", "args": ["./webhook.ts"] }
  }
}
```

This entry runs a server file named `webhook.ts` with Bun. Claude Code reads the MCP config at startup and spawns every listed server as a subprocess, so a webhook channel's HTTP listener opens on its configured port automatically. The developer does not start the server by hand.